If sending, labeling or the AI analysis throws while the email-agent demo (anthropics/claude-agent-sdk-demos) is forwarding a bug report, the caller receives an ordinary return value in place of an exception. That value has `success: false` and a message that begins "Failed to forward bug report:" and ends with `error.message`. The failure is also logged with "error" as the second argument. Both steps live in the `catch` block of the TypeScript handler for the one-click action `forward_bugs_to_engineering`, with the logging done by `context.log`.

```typescript
context.log(`Failed to forward bug report: ${error}`, "error");
return { success: false, message: `Failed to forward bug report: ${error.message}` };
```